Retrying everything forever seemed safe to the developer of a bike-share repair dispatcher, until a worker spent all night resending an answer to an archived session.

The reference Python loop for Claude Managed Agents sorts failed sends by status:

```python
while True:
    try:
        await sessions.events.send(session.id, events=[event])
        return
    except APIError as error:
        status = getattr(error, "status_code", None) or 500
        if status in (401, 403):
            raise
        if status < 500 and status not in (408, 409, 429):
            return
        await asyncio.sleep(10)
```

A 401 or 403 is raised. Statuses 408, 409, 429 and every 5xx are tried again at 10-second intervals, and an `APIError` without a status code counts as 500. Anything else below 500 means the event is dropped, since repeating it cannot change the response; an archived session is one such case. `sessions` is `AsyncAnthropic(max_retries=10).beta.sessions`.